**Looking up a single environment by its ID in the Claude API**

A developer who already holds an environment's ID and wants to see that environment's name, description and configuration sends a GET request to a path ending in the ID. In the Claude API, that path is `/v1/environments/{environment_id}`, and the operation is called Get Environment. It retrieves exactly the environment that the ID names. The endpoint is part of the Claude API's beta surface, and example requests to it carry the header `anthropic-beta: managed-agents-2026-04-01`.